**Q: Our senior people are the reason clients stay with us, but there are only a few of them. How is Claude supposed to help with that?**

According to Anthropic's guide "The AI investment firm," a firm already has an edge in three places: its proprietary data, its house methods and the judgment of its senior people. The limit is time, since senior people only have so many hours. The guide says that when they write down how they work, Claude can apply their methods to more names, deals and decisions than they could cover alone. Claude can also draw on more sources for each of those names, deals and decisions.